A hospital network's desktop team wants its contractors to see only a short set of plugin sources in Claude Desktop 3P. Many contractors also belong to department groups that have their own sources, and those should not leak in.

The Enterprise Admin Console handles this with permission policies, its ranked per-group settings. For each user, the highest-ranked policy that sets **Plugin marketplaces** decides whether marketplaces from other policies and from the organization-wide list are included. When the **Also include the organization’s marketplaces** checkbox is cleared in that policy, the user gets that policy's marketplaces and no others.

The administrator ranks the contractor policy above the department policies, clicks **Edit** next to **Plugin marketplaces**, and clears the checkbox. If the policy's list is empty at that moment, the console copies in the organization-wide marketplaces, so the unwanted ones have to be removed.